Developers normally request review of a connector in the Claude Console when they want sign-up from your connector, a beta feature that greets people adding the connector with a **Continue with Claude** choice. That route is closed to organizations that have certain data settings, and they get in touch with Anthropic support in its place. One setting with this effect on the Console organization is HIPAA readiness.